Continuous Threat Exposure Management, or CTEM, is the security industry's process of identifying, prioritizing, validating, and remediating exposures. The Kai case study on claude.com argues that CTEM was designed to be executed by humans, so every phase that depends on human investigation or coordination becomes a bottleneck. A vulnerability stays exploitable for as long as the cycle is stalled, and in the case study's words, "a process measured in weeks never catches up to attackers who move in hours."